**We sort our Claude jobs into separate batches: one for images, one for chats, one for thinking. Is that sorting required?**

It isn't. The Message Batches API handles every request in a Message Batch independently of the others, so one batch can contain different kinds of Messages requests side by side. A vision request can sit next to a multi-turn conversation, a request with a system message, and one that uses extended thinking.

You can merge your three batches into one, provided the result stays within the batch limits of 100,000 requests or 256 MB, whichever is reached first. Each request must also avoid the few parameters that batches reject, such as `stream: true`.